Logs may show a Claude request that a safety classifier declined and that was never retried on another model, although fallback was set up for it. One thing to check is what the request contained. A refusal with no fallback attempt can happen when the request includes a schema, which is the case with structured outputs and with strict tool use. Configured fallback is no guarantee of a retry for those requests.